Losing a cached prompt prefix to free only a few tokens is a poor trade, and tool result clearing on the Claude API invalidates the prompt cache whenever it removes content. To make each invalidation worthwhile, a developer can require a floor on the tokens removed per clearing, for example `{"type": "input_tokens", "value": 5000}`. That value goes in `clear_at_least`, inside a `clear_tool_uses_20250919` edit. Context editing is in beta and needs the `context-management-2025-06-27` header.